**An outdated app version as a cause of status line trouble**

Updating the app is the remedy for one status line problem in Claude Desktop on third-party (3P), where the status line is organization text printed above the message box by an installed program. The version that matters here is 4.16336.0. A device running anything older can be recognized from `main.log` in its logs directory: a search for `sessionStatusLine` turns up the entry `sessionStatusLine.platformOverrides ignored`, and that device needs the update.